`ANTHROPIC_AUTH_TOKEN` goes unused when `ANTHROPIC_API_KEY` is set in the same environment and the code passes no credential. An Anthropic SDK client for Claude API version `2026-10-21` holds one credential, and in this situation it is the API key. The Python SDK v2 and TypeScript SDK v1 log a warning about the two variables a single time. Passing the token in code makes it the client's credential:

```python
client = Anthropic(auth_token=token)
```